**Exercise: allowed or refused under the EFS role policies**

Each request below comes from one of Anthropic's IAM roles in a customer's Amazon S3 bucket for Enterprise Frontier Safeguards (EFS). Judge it against the Terraform setup file, whose published copy is for review only. "Identity" means the source identity that the caller set when assuming the role.

1. Transcripts role, identity `anthropic-efs-transcripts`, puts `transcripts/a` with `aws:kms` and the key's full ARN, but no `If-None-Match`.
2. Transcripts role, identity `anthropic-efs-transcripts-check`, deletes a version of `transcripts/a`.
3. Review role, non-removal identity, puts `review-cases/c1` with SSE-KMS and the bucket's key, without `If-None-Match`.
4. The same session puts `review-notices/n1` in the same way.
5. Review role, identity `anthropic-efs-review-removal`, deletes a version under `review-responses/`.
6. A principal in Anthropic's account that is not a named removal caller tries to assume the review role with its removal identity.

**Answers**

1. Refused. A transcript write needs the identity, SSE-KMS, the full key ARN and `If-None-Match`. The header makes S3 reject a write onto a name that is taken.
2. Refused. The check identity writes, lists and deletes only under `transcripts/test-setup/*`, and its probe write also needs SSE-KMS, the key ARN and `If-None-Match`.
3. Allowed. The statement for `review-cases/*` has no `If-None-Match` condition.
4. Refused. Writes under `review-notices/*` and `review-summaries/*` are create-only and must carry the header.
5. Refused. The removal identity lists and permanently deletes versions under `review-cases/*`, `review-summaries/*` and `review-notices/*` only. It is also shut out of the role's object read, write and `s3:ListBucket` statements.
6. Refused. `OnlyNamedRolesMayRemove`, a Deny in the trust policy of both the transcripts and review roles, blocks `sts:AssumeRole` with the removal identity for every ARN outside the role's removal callers.